Marcus teaches high school computer science and is trying the Agent Battle workshop from Anthropic's `anthropics/cwc-workshops` repository. He would rather not chase Java or port problems by hand, and he wonders how his coding assistant could know this project's particular failures.

The `agent-battle/` directory supplies that knowledge. `CLAUDE.md` is a troubleshooting playbook that Claude Code reads, and `.claude/commands/` defines two slash commands, `/cwc-setup` and `/cwc-fix`. Marcus exports his environment variables first so that Claude Code inherits them, then launches it:

```bash
claude --permission-mode acceptEdits
```

At the Claude Code prompt he types:

```
/cwc-setup
```

Claude then installs dependencies, starts the local Minecraft server and bot, connects the bot to the event relay, and fixes what breaks on the machine (Java, npm, ports, PEP-668, stale processes). Setup ends with `▸ ready`. If anything breaks afterward, Marcus types `/cwc-fix`.